Summary indexed documents is the approach to consider when basic retrieval-augmented generation (RAG) falls short in a Claude application. RAG, which retrieves relevant documents and passes them to a large language model (LLM), is the usual way of searching a document collection with an LLM. A basic RAG setup might be insufficient in two situations: when the documents are large, and when precise information retrieval is crucial. For those scenarios, summary indexed documents serves as an advanced RAG method that ranks documents by means of summaries that Claude writes.